Getting from a PDF with fillable fields to a completed copy takes four steps under Anthropic's instructions for Claude. Step one lists the fields with `extract_form_field_info.py`. Step two renders each page as a PNG with `convert_pdf_to_images.py`, and Claude studies those images to determine the purpose of every field. Step three is writing `field_values.json`, which holds the value for each field. Step four passes that file to the fill script:

```
python scripts/fill_fillable_fields.py <input pdf> <field_values.json> <output pdf>
```

This sequence is the fillable-form path in FORMS.md, part of the pdf skill in the anthropics/skills GitHub repository.